Two routes get past a Linux permission error on an M5Stack board's serial port. One is a single run of the orchestrator script with root rights, `sudo python3 scripts/onboard.py ...`, which works once. The lasting route is group membership:

```bash
sudo usermod -aG dialout $USER
```

Logging out and logging back in must follow, as existing sessions do not see the new group. From then on, pyserial's port-open succeeds cleanly in user mode, which is why m5-onboard, the provisioning skill of the cwc-makers plugin, rates this option strictly better than sudo.